# Code review: a shell step that adds an RBAC Group member

A teammate submitted this step for a Claude Enterprise organization's onboarding script. It calls the Claude API's Add RBAC Group Member endpoint, part of the RBAC Groups API that only Claude Enterprise organizations can use.

```bash
curl https://api.anthropic.com/v1/organizations/rbac_groups/$RBAC_GROUP_ID/members \
    -H 'Content-Type: application/json' \
    -H 'anthropic-version: 2026-10-21' \
    -H "Authorization: Bearer $ANTHROPIC_API_KEY" \
    -d '{"user_id": "user_01WxYzAbCdEfGhJkMnPqRsTu"}'
```

**Method and path: approved.** The endpoint is `POST /v1/organizations/rbac_groups/{rbac_group_id}/members`, and curl sends a POST when `-d` supplies a body.

**Headers: approved.** `anthropic-version` is an optional string header here, and the step sends `2026-10-21`. The `Authorization` line uses double quotes so that the shell expands `$ANTHROPIC_API_KEY`.

**Error handling: changes requested.** The step never inspects the outcome. Please capture the HTTP status and the body, then read `error.details.error_code`, which is where this endpoint reports its specific errors. `rbac_group_grants_owner_access` and `rbac_group_owner_access_unconfirmed` both come with HTTP 400, so a branch on status alone would treat them as one case. `sandbox_egress_restricted` comes with HTTP 403. Add a fallback branch as well, because the general HTTP errors can be returned by this method like any other.

**Target group: question.** Was the group in `$RBAC_GROUP_ID` provisioned by an identity provider? If its source type is `"scim"`, its membership cannot be modified via the API and this step cannot add the User.